**Q: `[verify]` versus `[verify-pinpoint]` in the privacy-legal gap analysis: what separates them, and which is riskier?**

Both tags mark model-knowledge citations in the reg-gap-analysis skill of Anthropic's claude-for-legal repository, and `[verify-pinpoint]` is the riskier one.

`[verify]` covers citations that are real but should be verified: specific implementing regulations, agency guidance, case holdings, thresholds, effective dates and newly enacted state statutes.

`[verify-pinpoint]` covers pinpoint citations, which point to an exact spot in a text: specific subsection letters, volume and page numbers, paragraph numbers and regulatory subpart references. According to the skill, these carry the highest fabrication risk and should always be verified against a primary source.